"Why is my balance dropping when I haven't opened the app?" asked Priya, a freelance copywriter whose iPhone has a Claude-made tile that fetches headline ideas from Claude.

The spending comes from her custom widget, a Claude for iOS feature in beta on the Pro, Max, and Ultra plans. Once she is past her plan's usage limit, new widgets, changes, answers, and safety checks (Claude's checks of a widget's actions) draw on usage credits if credits are turned on. This happens even while the Claude app is closed. If Priya also turned on auto-reload, it can buy more credits.

She has two ways to stop the spending. She can delete the widget and then check Scheduled for any task it used, or she can turn off usage credits in Settings > Usage.